Two postdocs share an office and a question about settings. One has tumor and normal DNA samples and wants variants from them; the other has data on open chromatin and is being asked for a number she must choose. The nextflow-development skill, in the bio-research plugin of Anthropic's knowledge-work-plugins repository, gives the options for both.

For the nf-core sarek pipeline, which does variant calling on WGS/WES data, the skill names haplotypecaller as the tool for germline variant calling and mutect2 for somatic variant calling. If the first postdoc wants somatic variants, mutect2 is the listed tool. For the nf-core atacseq pipeline, which analyzes chromatin accessibility from ATAC-seq data, the setting is `read_length`, and its options are 50, 75, 100 or 150. The skill tells Claude to confirm these choices with the user before running either pipeline.